# Infrastructure brief: disks, hosts and installers for Claude Desktop

For teams that run the computers and servers behind Claude Desktop, the December 2026 releases touched five resources.

**Cowork's disk.** Third-party (3P) deployments gained `coworkVmDiskSizeGB` in v19.9903.0 (2026-12-10). It sets the size of each user's disk for Cowork's working files, between 10 and 100 GB, with 10 used when the key is unset. An existing disk keeps its files and grows at the next start, provided the computer has 5 GB free.

**The Claude tab's workspace.** A 3P change in v19.28495.1 (2026-12-15) allowed the workspace on macOS and Linux to use less disk space from its next update. Macs need some space kept free: on a full disk, files just written inside the workspace can be damaged, and commands fail until the app is restarted.

**Ubuntu packages.** Cowork switched to HTTPS for Ubuntu package updates in v19.9903.0. A firewall in that path has to allow HTTPS to `archive.ubuntu.com` and `security.ubuntu.com`, plus `ports.ubuntu.com` on Arm computers.

**SSH hosts.** Version 19.9903.1 (2026-12-10) bundled Claude Code 2.1.345 and needed it on SSH hosts. Administrators who installed it themselves, served it from a mirror, or started their own copy through a launcher had to add it before computers updated, or those computers might not reach SSH sessions there.

**Offline installs.** From v19.28495.1, an offline 3P install with `disableAutoUpdates` on asked for a reinstall when a packaged file couldn't be installed, and no longer contacted Anthropic's download server.